**Q: How does Anthropic itself pitch Claude Mythos 5, and is there a catch?**

Anthropic sums up Claude Mythos 5 in one line: "most capable model for cybersecurity and biology research." Two research areas are named there, so the positioning covers biology as well as security.

The catch is the label that sits beside that line: "Verification required." Claude Mythos 5, model ID `claude-mythos-5` on the Claude API, can be used only by organizations that have passed one of Anthropic's verification programs. The Cyber Verification Program is an example. If the tagline describes your work, the way in is to apply to the program that covers your use case.